Two minutes after changing a setting so that outside keys would work, Sam, a Pro subscriber, reran his script in a Claude Code cloud session and got the same HTTP 403. He had turned on **Allow API keys and sign-ins from any organization** at **Settings > Capabilities**, which lets sessions use any organization's keys, including his Claude Console key.

The setting isn't instant. It takes about 15 minutes to take effect, after which Sam starts a new session. Turning it off also takes about 15 minutes, and sessions that start or resume before then can keep using other organizations' keys until they stop. On Team and Enterprise, an Owner changes it at **Organization settings > Capabilities**. Turning it on isn't recommended, because everyone in the organization loses the protection that blocks other organizations' credentials. If calls still fail, Sam runs the script outside the session.